Claude Tag activity is among the things that the Claude platform's organization Analytics API measures daily. The unit of measurement is one linked user on one given day, which is narrower in wording than the "single user" that describes the Claude.ai or Claude Code metrics objects. The object that carries these Claude Tag activity metrics is `AnalyticsClaudeTagMetrics`.